**Q: Quick outline of how Claude builds the parity harness in the Claude Code Migration Kit?**

The kit calls that harness the judge, and `prompts/00b-judge-setup.md` tells Claude to use a workflow and build it in three steps:

1. **Categorize** the existing tests as portable or internal-bound.
2. **Rewrite for portability**, turning portable tests into assertions that run against both old and new code through an external interface.
3. **Validate the judge against known answers**, first the original code and then deliberately broken versions of it.

The kit marks this prompt as designed but not yet dogfooded, so its output should be treated as a draft to debug.